**Handoff note: operating approved Agent Skills through the Claude Skills API (Python logging example)**

To the engineer taking over: three operational facts shape this job. An Agent Skill here is a reviewed directory of instructions that our application includes in Claude API requests.

**Releasing.** Upload an approved Skill through the Skills API to make it accessible across the workspace. Then enter it in our internal registry with three fields at minimum: purpose, owner, and version.

**Request size.** The Claude API accepts a maximum of 20 Skills per request. When a role outgrows that number, either fold narrow Skills into broader ones or send each task type to its own Skill set.

**Visibility.** Usage analytics are not currently available through the Skills API. We track which Skills go into each request with logging in our own application. This helper uses only the Python standard library and runs before a request is sent:

```python
import logging

logger = logging.getLogger("skill_usage")
MAX_SKILLS_PER_REQUEST = 20

def record_skills(task_type, skill_names):
    if len(skill_names) > MAX_SKILLS_PER_REQUEST:
        raise ValueError("Too many Skills for one request")
    logger.info("task=%s skills=%s", task_type, ",".join(skill_names))

record_skills("sales", ["querying-pipeline-data", "updating-crm-records"])
```

The log shows which Skills were included in a request, not whether the results were good. For that, collect feedback from users and rerun the evaluations periodically, since drift or regressions can appear as workflows and models evolve. The registry tells you which owner to contact when a rerun turns up a problem.